# Security questions about Claude Tag's federated cloud access

Claude Tag's federated agent access gives Claude in Slack channels credentials for AWS roles and Google Cloud identities. These answers cover which controls remain the admin's job.

**Is checking the audience enough in an AWS trust policy?**
No. All organizations share the audience `sts.amazonaws.com`. Add a condition on the `sub` claim, the token's subject, next to the audience condition.

**Does each AWS request use new credentials?**
Not necessarily. Credentials from a role session can be reused for the same agent until shortly before expiry, and one agent may have several role sessions running at once. Repeated 403 responses from AWS make Claude sign in again within about five minutes (current behavior, may change).

**Can Claude change Google IAM policies?**
With **Block requests that mint new credentials** on, Agent Proxy refuses `setIamPolicy` on any resource. On services that it doesn't refuse entirely, reads such as `getIamPolicy`, `testIamPermissions`, and `tokeninfo` pass.

**How does the block recognize a credential call?**
On those services it matches method names (current behavior, may change). A `generate`, `refresh`, `exchange`, `fetch`, or `acquire` method ending in words like `Token`, `Key`, `Secret`, or `Password` is refused. So are signing methods such as `signJwt` and `signBlob`, and Compute Engine `setMetadata`. Bigtable's `generateConsistencyToken` passes, and it returns no credential.

**Does it catch everything?**
No. Some calls that create or read keys, passwords, or tokens, or that alter who has access, may get past it. Tool calls to Google's Model Context Protocol (MCP) endpoints go unchecked unless the whole service is refused, and they can do the same thing as a refused request.